**Does Claude's Research only look at the web?**

*I assumed Research in Claude was just a longer, slower web search that only reads public websites. Is that right? I'm deciding whether to bother with it for my job hunt.*

That assumption misses half of what it covers. Research searches across your tools as well as the web, so it is not limited to public websites. It draws on both to produce a thorough report with source citations.

For a job hunt, this makes it the feature to enable when you want in-depth analysis of target roles and companies. You turn it on from the (+) menu in the chat bar. Web Search remains the option for quick, specific answers, such as finding a skill-building program or a detail on an employer.